**Retrieving the most relevant tool definitions**

Retrieving matching tools in the Claude Cookbook's "Tool search with embeddings" recipe takes a plain-language description of the need and, optionally, a count of results. The description is a string passed as `query`. The count is an integer passed as `top_k`, and five tools are returned if it is omitted. This Python call asks for three:

```python
test_query = "I need to check the weather"
test_results = search_tools(test_query, top_k=3)
```

A `list[dict[str, Any]]` holding the best-matching tool definitions comes back from the function, which is declared as `search_tools(query: str, top_k: int = 5)`.